Step four of the Zoom plugin's Meeting SDK triage intake, headed "Inputs (Copy/Paste)", requests exact values and formats from the developer, with secrets redacted. Among the inputs it lists are `meetingNumber`, which should be digits only, the `passcode` or `password`, `userName`, and `sdkKey`. The intake, a reference in the partner-built Zoom plugin for Claude, marks `sdkKey` as OK to share.